**pip line for the Claude + MongoDB RAG cookbook?**

Run this in a notebook cell:

```
%pip install pymongo datasets pandas anthropic voyageai
```

That is the install command from the Claude Cookbook tutorial "How to build a RAG system using Claude and MongoDB", published March 6, 2024. It pulls in five Python packages. `pymongo` talks to the MongoDB database, `datasets` comes from the Hugging Face ecosystem, `pandas` handles data manipulation, `anthropic` provides access to Claude models, and `voyageai` provides access to VoyageAI's embedding models. The command appears in Step 1 of the tutorial, which covers library installation, data loading and preparation.